**Code review: a recalculation script for the Excel demo agent**

A contributor working in `excel-demo/agent` of the anthropics/claude-agent-sdk-demos repository proposed these commands. They are meant to reinstall the Excel agent's Python dependencies and then recalculate the sample budget with `recalc.py`, the xlsx skill's script for recalculating formulas through LibreOffice.

```bash
pip install -r requirements.txt
python .claude/skills/xlsx/recalc.py 30 budget_tracker_template.py
```

**Comment 1: activate before installing.** Reinstalling dependencies takes two commands in order. Run `source .venv/bin/activate` to enter the virtual environment, and then run `pip install -r requirements.txt`. The `recalc.py` call also belongs after activation.

**Comment 2: the arguments are reversed.** The usage is `python .claude/skills/xlsx/recalc.py <excel_file> [timeout_seconds]`. The file comes first, and the timeout in seconds follows it. The brackets mark the timeout as optional, so the `30` may stay or be dropped.

**Comment 3: wrong file.** `budget_tracker_template.py` is a Python template for budget tracking. The sample budget data is in `Budget_Tracker.csv`, and the folder's other data file, `Income_Tracker.csv`, holds sample income data.

**Comment 4: the question about LibreOffice.** The contributor asked whether to add a step that configures LibreOffice. `recalc.py` handles that configuration automatically on its first run, so the commands can stay without it.

The revised version:

```bash
source .venv/bin/activate
pip install -r requirements.txt
python .claude/skills/xlsx/recalc.py Budget_Tracker.csv 30
```